A user who has to stop setup midway keeps their earlier answers. Fields still unanswered are marked `[PENDING]`, not `[PLACEHOLDER]`, and a comment beginning `<!-- SETUP PAUSED AT:` names where they stopped, at the top of `~/.claude/plugins/config/claude-for-legal/legal-builder-hub/CLAUDE.md`. Saying "stop", "pause" or "let me come back to this" triggers the save. Running `/legal-builder-hub:cold-start-interview` again brings a choice between resuming and starting over, with no repeat of answered questions. This pause-and-resume behavior is specified in the cold-start-interview skill of `legal-builder-hub`, in the anthropics/claude-for-legal repository.